**Q: What fields go in an MCP notification? Can I put an `id` on it so it's easier to track?**

Leave the `id` out. Under the Model Context Protocol (MCP) specification 2026-07-28, notifications MUST NOT include an ID. A notification, which is a one-way JSON-RPC message that gets no response, has this shape:

```typescript
{
  jsonrpc: "2.0";
  method: string;
  params?: {
    [key: string]: unknown;
  };
}
```

The `jsonrpc` field is the string `"2.0"`, `method` is a string, and `params` is an optional object with string keys. An MCP request has the same three fields plus `id`, which requests MUST include as a string or integer that is not `null`. The missing `id` is what separates the notification shape from the request shape.